**Error handler for "this customer is no longer linked": which codes do I catch?**

Catch two. After a Linked billing connection (Claude Platform, beta) ends, requests billed to that customer are typically refused with `user_profile_billing_not_authorized` within about 10 seconds. That holds when your app still exists and no new connection has replaced the ended one. A request that carries the ended connection's access token can get `401 authentication_error` instead, so a handler that watches only for the first error will miss some cases.

To confirm, look at your User profiles page, where the customer's profile reads **Unlinked**. Keep that profile: you can link the customer again with the same one.